A music label has retired a promo site and wants one rule that turns Claude away from it. The developer starts drafting long lists of ports, verbs and URL paths so that nothing gets missed.

None of those lists is needed. In the Claude Tag API, which is in beta and limited to Claude Enterprise organizations, a Bundle holds domain entries that allow or block requests. A block entry added with only `hosts` in its `match` object takes the widest defaults: every port, every HTTP method and every path on the named hosts.

```json
{
  "match": {"hosts": ["promo.example.com"]},
  "action": {"type": "block"}
}
```

Adding `ports`, `methods` or `path_patterns` as lists would limit the entry to what they name. Allow entries default differently, to port `443` with `GET`, `HEAD` and `OPTIONS`.